The reference flow in the Zoom plugin's iOS Meeting SDK architecture guide has four stages. It begins at the iOS UI, moves to a Meeting Coordinator, continues to a Backend Sign Service, and ends at the Meeting SDK. The Zoom plugin is a partner-built Claude plugin in Anthropic's knowledge-work-plugins repository, and its guide writes the sequence on one line:

```text
iOS UI -> Meeting Coordinator -> Backend Sign Service -> Meeting SDK
```